**Q: Consent rules vary depending on where a company is incorporated. What does the corporate-legal `/written-consent` skill check about that before it drafts?**

Step 4 of the skill, in Anthropic's claude-for-legal repository, tells Claude to look up the state of incorporation in `~/.claude/plugins/config/claude-for-legal/corporate-legal/CLAUDE.md` and research that state's written-consent requirements before drafting. The questions include:

- Whether a board written consent requires unanimity, or a lower threshold is permitted.
- Whether notice to non-signatory directors is required, and on what timing.
- For stockholder consents, whether notice to non-signatory stockholders is required, and on what timing.
- What form of signature is valid: wet ink, electronic or counterparts.